A documentary studio has Claude prepare lengthy background briefs in bulk, using a setup where a turn can pause and be picked up again. To keep things tidy, the developer plans to collect all output in a single weekly sweep.

That schedule is risky for Message Batches API requests that use Resumable Messages. For these requests, the result type `succeeded` does not always mean finished work: the result can be a paused turn. Continuing it depends on a resumption token, and the token can expire soon after the batch ends.

The studio should poll the batch, and as soon as `processing_status` reads `ended`, go through the `succeeded` results, check each for a pause, and resume any paused turn promptly. A sweep several days later could find a paused brief whose token has already expired.